Claude Cowork can serve as the tactical execution layer of a startup's go-to-market (GTM) function, according to the Scale-stage chapter of Anthropic's Founder's Playbook. The work listed for it includes content pipelines, outbound sequences, analyst briefing logistics, newsroom and PR cadences, CRM hygiene and pipeline reporting. The playbook also includes the many other recurring cycles that turn GTM strategy into actual commercial motion.